**I assumed the model decides everything it pulls from an MCP server. Is that right?**

Only partly. A Model Context Protocol (MCP) server offers its functionality through three building blocks, and a different party controls each one:

| Building block | What it is | Controlled by |
| - | - | - |
| Tools | Functions the server runs | Model |
| Resources | Read-only data for context | Application |
| Prompts | Pre-built instruction templates | User |

The model is in charge of tools only. Resources are under the control of the AI application, and prompts belong to the user. When you design a server, ask who should trigger a capability, because the answer points to the building block that fits it.